Starting a brand-new Claude Code plugin for his robotics lab, Tomás finds two ways to lay out a slash command and wonders whether picking the wrong one will change how it behaves.

The example-plugin in anthropics/claude-plugins-official answers this directly. It calls the `commands/*.md` layout a legacy format and says new plugins should prefer the `skills/<name>/SKILL.md` directory format. Both are loaded identically, and the only difference is file layout. The plugin shows the same example in both places:

```
skills/example-command/SKILL.md     # preferred for new plugins
commands/example-command.md         # legacy layout
```

Since Tomás is building from scratch, he creates a subdirectory under `skills/` named after his command and puts a `SKILL.md` inside it. The example-plugin keeps its `commands/` file as a reference for the legacy layout.